# Worked Example: A Lookalike Product and a D-Number

Suppose a company holds patent `D712,345` and sees a competitor's product with a similar shape. Its counsel runs `/ip-legal:infringement-triage`, a skill in the ip-legal plugin of `anthropics/claude-for-legal`. The skill's instructions to Claude lead through these steps.

**Step 1: classify.** The `D` prefix marks a design patent under 35 U.S.C. §171, whose single claim is defined by the drawings. Claude is told to skip the claim chart, the doctrine of equivalents and element-by-element mapping, since treating a figure as a utility-style list of elements is wrong doctrine.

**Step 2: frame the test.** The standard is the ordinary-observer test of *Egyptian Goddess, Inc. v. Swisa, Inc.*, 543 F.3d 665 (Fed. Cir. 2008) (en banc). Would an ordinary observer who knows the prior art designs be deceived into thinking the competitor's design is the same as the patented one? The comparison is of overall ornamental appearance, not individual elements. The competitor's product must appropriate the novelty that sets the patented design apart from the prior art. That "point of novelty" is a guidepost inside the test and not a separate test.

**Step 3: filter for function.** Design patents cover ornamental features only. If the two products resemble each other in features dictated by function, Claude should flag that the overlap may lie outside the patent's scope.

**Step 4: cross-flag trade dress.** The same shape facts usually also raise trade dress under Lanham Act §43(a) (15 U.S.C. §1125(a)). Product configuration trade dress needs secondary meaning (*Wal-Mart Stores, Inc. v. Samara Bros., Inc.*, 529 U.S. 205 (2000)) and must be non-functional (*TrafFix Devices, Inc. v. Marketing Displays, Inc.*, 532 U.S. 23 (2001)). It runs as a parallel track, with different tests but overlapping evidence.

The result is a set of flags for an attorney, not a finding.